Two developers at a podcast studio disagree about how to capture interviews held on Zoom. One wants to use a ready-made library, and the other wants to write the socket handling himself.

The zoom-rtms skill in the partner-built Zoom Plugin (anthropics/knowledge-work-plugins repository) treats this as the decision point for Zoom Realtime Media Streams (RTMS), Zoom's WebSocket-based way of delivering live media to a backend. The SDK handles the WebSocket complexity, reconnects automatically and needs less code, and the skill calls it best for most use cases. A manual WebSocket implementation gives full protocol control, but it takes more code and leaves reconnection to the developer. The skill calls it best for custom requirements.

Unless the studio has such custom requirements, the skill's guidance favors the SDK, starting at `examples/sdk-quickstart.md`. The manual route is covered in `examples/manual-websocket.md`.